**Q: How can I tell from the Compliance API that our org changed how much Claude may do in Claude Meetings calls with external guests, say from answering to just transcribing?**

Look for an update of type `claude_meetings_guest_call_limit` in the `updates` array of a `ClaudeOrganizationSettingsUpdated` activity from `GET /v1/compliance/activities`. It records a change to the most that Claude may do in meetings with other external guests:

- `"answers"`: Claude may answer.
- `"asks_first"`: Claude may answer once a member approves it.
- `"only_transcribes"`: Claude may only transcribe.

`"unspecified"` and null are also possible in either optional value field. A null `previous_value` means the setting had not been set for the organization, so the default applied. Your example would look like this:

```json
{
  "type": "claude_meetings_guest_call_limit",
  "previous_value": "answers",
  "current_value": "only_transcribes"
}
```